Managing PagerDuty services through the API splits across two paths, according to the pagerduty-api skill in Anthropic's claude-tag-plugins repository. Reading, updating or deleting one service uses GET, PUT or DELETE on `/services/{id}`, and listing uses `GET /services` with `query`, `team_ids[]`, `include[]` and `sort_by`. Defining a new one takes a `service` object holding `"type":"service"`, `name`, `description`, `escalation_policy`, `"alert_creation":"create_alerts_and_incidents"`, `incident_urgency_rule`, `auto_resolve_timeout` and `acknowledgement_timeout`, sent to `POST /services`.